**Change A and change B each shortened the wait in my tests. Can I just add up the savings and report the stack?**

You can't. In a measured latency search on a Claude API workload, a stack of changes counts only once that exact configuration has been measured. The single-change numbers were each taken against the baseline, your current setup, and changes interact, so separate savings aren't a measurement of the pair. A number taken on one Claude model is also only an estimate on another. To claim the stack, run it on your eval with the model, effort level and thinking setting you intend to report, and use what that run shows.